# Audit: an allowlist of model IDs for structured outputs

A team keeps a list of the models that its service may call with structured outputs, the stable Claude Platform feature that makes a response follow a JSON schema sent with the request. The list is meant to be complete. This audit compares the draft with the supported models, one family at a time.

| Family | Draft contains | Finding |
|---|---|---|
| Claude Haiku | `claude-haiku-5-5` | One ID is missing |
| Claude Sonnet | `claude-sonnet-5`, `claude-sonnet-5-5`, `claude-sonnet-5-6` | One ID is missing |
| Claude Opus | `claude-opus-5`, `claude-opus-5-5`, `claude-opus-5-6` | Four IDs are missing |
| Claude Fable | `claude-fable-5`, `claude-fable-5-1`, `claude-fable-5-2` | Complete |
| Claude Mythos | `claude-mythos-5`, `claude-mythos-5-1`, `claude-mythos-5-2` | One ID is missing |

**Haiku.** Two Haiku models are supported, so `claude-haiku-4-5-20251001` belongs beside `claude-haiku-5-5`.

**Sonnet.** The supported set has four members, and the absent one is `claude-sonnet-4-6`.

**Opus.** Seven Opus models support structured outputs. The draft overlooks the 4-series entries: `claude-opus-4-5-20251101`, `claude-opus-4-6`, `claude-opus-4-7` and `claude-opus-4-8`.

**Fable and Mythos.** Both families are covered at versions 5, 5-1 and 5-2. Mythos has a fourth entry, `claude-mythos-preview`, which needs to be added.

**Dates in IDs.** Two of the additions end in a date: `claude-haiku-4-5-20251001` and `claude-opus-4-5-20251101`. They are the only dated IDs in the supported list, and their dates differ, so each should be copied in full.

After the seven additions, the allowlist holds twenty IDs: two Haiku, four Sonnet, seven Opus, three Fable and four Mythos.